Rafael's inventory connector has been in the Claude directory for a long time, and all its users still reach it over the legacy WebSocket transport. In the developer portal he sees a ranking and a count of accounts that used a tool, yet call totals, error rates, and latency are blank.

The beta directory metrics come from two places. Tool call totals, error rates, and latency are measured at Anthropic's HTTP connector proxy. The **Used a tool** count and directory rank are measured from the MCP message stream, which covers both the HTTP and legacy WebSocket transports. A server reached only over legacy WebSocket therefore still gets a **Used a tool** count and a directory rank, but no tool call totals, error rates, or latency data. Rafael's blank cards reflect his transport, not a lack of users.